**Timeline of a trade-study-report run**

This is the order of events when the trade-study-report skill in the Claude for Manufacturing plugin is put to work on a choice between design options.

**Earlier, during onboarding.** The plugin's `onboarding` skill captures the plant's trade study memo template under `## Plant context`, where trade-study-report later finds it.

**The request.** Someone says "write the trade study," "compare these options," "which design should we pick," "score these against the requirements," or "how sensitive is this decision to the weighting." These are the phrasings the skill is meant for.

**Plant setup.** Before anything else, the skill has Claude run this command from the task's own folder, and forbids a `cd` into the plugin:

```
python3 -I <this skill's folder>/../../shared/scripts/plant_setup.py find
```

The `setup_page_first` step comes next, followed by reading the profile at `profile_path` and any rate at `rates_path`.

**Inputs.** The matrix arrives in Excel, in Word or through conversation. It is joined by analysis results per option, a Microsoft 365 document of requirements and constraints, and earlier trade studies used for format and precedent. Cost for each option is drawn from estimates, from NetSuite standard cost or from Infor M3 last purchase price.

**Scoring.** The matrix of criteria, weights, options and scores is loaded and checked, after which weighted totals are computed and the options ranked.

**Testing the result.** The sensitivity analysis follows, and then a separate check of constraint compliance.

**Deliverables.** The memo is written with its recommendation, reasoning, what was ruled out and risks. Last comes a scored comparison table in reviewable form.